A meal-planning app built on Claude was scored against its eval two weeks ago. Today the developer tries a new system prompt, sees three extra points, and is about to keep it. Out of curiosity she reruns the old prompt, and it also scores higher than it did two weeks ago.

This is a known trap in hill-climbing a Claude-powered app on an eval: identical code commonly drifts by a few points between measurement days. When time or an environment change separates the baseline (the original run of the unmodified app) from a round, the workflow scores a no-change control alongside the candidate. The control is the app without this round's change, measured now. The keep-or-revert decision is gated against the control's score and ignores the stale baseline number, so the new prompt has to beat today's control.